The `multiagent` block of a Claude Managed Agents (beta) agent contains `workflows`, the setting that turns dynamic workflows on or off. Dynamic workflows is the feature that lets the agent write programs that run many agents and start runs of them. Within `workflows`, the `predefined_agents` list names the predefined agents that a run can use. Spelling depends on the SDK language: C# and Go write `Multiagent`, `Workflows` and `PredefinedAgents`, while Java and PHP write the list as `predefinedAgents`.